A shopper who adds a budget or asks for products "under" some price is asking for a narrower set of results, and the Gadget Flow plugin in the Claude marketplace has a skill for such cases. Besides budget and price range, it can narrow Gadget Flow products by current discount, availability, must-have features, use case, collection, brand or category. The skill that does this is filter-gadgets.